Reading a single version of an eligibility list, as opposed to listing all of its versions, takes a request with an ID added to the `eligibility_lists` path. Anthropic's approval of the platform is a condition of making the call.

```
GET /v1/user_profiles/eligibility_lists/{eligibility_list_id}
```

The beta User Profiles API, the part of the Claude API where platforms register their end customers, calls this endpoint Get Eligibility List.